**Q: Is it true the ip-legal setup compares what I tell it against what our playbooks actually say?**

That's correct. The cold-start-interview skill of the ip-legal plugin in anthropics/claude-for-legal tells Claude to read the practice documents you share and extract the actual positions from them: enforcement thresholds, the approval chain, brand watch settings and open source (OSS) rules. Claude is also told to note the deltas, meaning the differences between the positions you state in the interview and what your templates and playbooks actually require. If you describe one approval chain and your enforcement playbook requires another, that gap is the kind of thing Claude is told to note.